An independent cinema and the restaurant next door both let customers log in with Claude accounts. For a dinner-and-a-movie discount, their developers compare lists of user identifiers and find no overlap, even for regulars who use both apps.

Signing in with Claude, a Beta Service, issues a pairwise `sub` claim in the ID token. Pairwise means that every OAuth app receives a different `sub` for the same Claude account. The rule covers a developer's own other apps too, so moving both apps under one owner wouldn't make the values match.

Within a single app, `sub` is stable, which lets the cinema recognize a returning customer. Each app should treat the value as an opaque, case-sensitive string of up to 255 ASCII characters and never parse it. The discount needs some other way to link customers.